**Giving tool calls context from earlier interactions**

An agent's tool usage lacks any context of earlier interactions unless the previous conversation is passed in. The Claude Cookbook tutorial published March 14, 2024, which builds a Claude RAG agent in Python as a LangChain XML agent (langchain 0.1.11), handles this in the dictionary that maps the agent's inputs. Alongside the user's `input`, it forwards a key named `chat_history`, as these two entries of that dictionary show:

```python
"input": lambda x: x["input"],
"chat_history": lambda x: x["chat_history"],
```